**Code review: verifying an editing tool on a Python MCP server**

*Change under review:* a new `edit_document` tool on a Model Context Protocol (MCP) server, with the fields `doc_id`, `old_str` and `new_str`. It replaces old text with new text in a document.

*Author's note:* "I ran `edit_document` in the MCP Inspector, the browser-based tester that ships with the Python MCP SDK, and it reported success."

*Reviewer's comments:*

Running it there was the right start, since the inspector shows the success status and any returned data for whichever tool you fill in and run. For a tool that modifies data, please add a second step: run the read tool afterwards to verify that the change was applied. A full check looks like this:

1. Select `edit_document` and fill in the form with `doc_id` set to `deposition.md`, `old_str` set to `This` and `new_str` set to `A report`.
2. Run the tool and confirm that it succeeds.
3. Switch to `read_doc_contents`, enter `deposition.md` and run it.
4. Confirm that the returned text now has "A report" where "This" used to be.

The inspector keeps a history of tool calls, shown on the left side in version 1. Use it to see which of these calls you have made and to repeat earlier ones.

If the read shows the old text, fix the server code, restart the inspector, test the tools right away and verify the results again.